**Setting up Kitty, Alacritty, Zed or Warp, and switching highlighting**

People running Claude Code in Kitty, Alacritty, Zed or Warp were covered by the `/terminal-setup` command starting with version 2.0.74, dated December 19, 2025. For anyone wanting to turn syntax highlighting off, or back on again, the same Claude Code version supplied a toggle: pressing ctrl+t while inside `/theme`.